A developer who wants Claude to see a reminder for a single turn does not have to delete it afterward and break the prompt cache. The Claude API can expire it in place: send the reminder in `messages` with `role: "system"` and add `clear_at: "next_user_message"`, under the beta `mid-conversation-system-clear-at-2026-08-21`. Availability follows mid-conversation system messages, for platforms as well as models. Those models are Claude Haiku 5.5, Claude Sonnet 5.5 and 5.6 (not Claude Sonnet 5), Claude Opus 4.8, 5, 5.5 and 5.6, Claude Fable 5, 5.1 and 5.2, and Claude Mythos 5, 5.1 and 5.2.

```json
{"role": "system", "content": "Run the tests before finishing.", "clear_at": "next_user_message"}
```